Suppose a service on Microsoft Foundry sends `server-side-fallback-2026-06-01` and its developers add a hand-written retry that redeems the credit token from a refusal. That header already qualifies. Any one of `server-side-fallback-2026-07-01`, `fallback-credit-2026-06-01` or `fallback-credit-2026-07-01` would qualify too. The same four options hold on Claude Platform on AWS, Claude Models on Google Cloud (Anthropic managed) and the Claude API. Each of them satisfies the beta header requirement of fallback credit, the Messages API beta for cheaper retries of refused requests on another model.